**Does `ant` do more than run a worker?**

*Hi! I've been using `ant beta:worker poll` for my Claude Managed Agents self-hosted setup and like staying in the terminal. Can I peek at the queue or cancel something from there too? I'm usually SSH'd into the worker anyway.*

Yes, the `ant` CLI has a command for each job:

```
ant beta:environments:work stats
ant beta:environments:work stop
```

The first inspects the environment's work queue, and the second stops a work item. Don't run them in that SSH session, though. These beta control-plane commands use the API key rather than the environment key, and the API key is an organization-scoped credential that the agent's tool calls could access on the worker host. Run them from your own workstation or another machine.